**Scopes, path names and patterns for Zoom whiteboards**

Before implementing a call to the Zoom Whiteboard API, look up its exact scopes on that operation's page in the Zoom API Hub, because scopes are set operation by operation and are often granular. For orchestration patterns, turn to the `../examples/` folder of the Zoom plugin's rest-api skill, but do not rely on it as the authority for path names. Discovering which endpoints exist is the job of the file that gives this guidance, the plugin's Whiteboard reference, `whiteboard.md`.